**Why a short visible answer can still hit the output limit**

A Claude API response breaks off after two paragraphs, though the limit seemed generous enough for ten. With thinking in play, the visible text is only one consumer of that budget: Claude's reasoning draws on it too, and a difficult request often needs enough reasoning to crowd out the answer. Look at the response's `stop_reason`. The value `max_tokens` means that thinking and text, added together, reached the `max_tokens` limit set in the request.